The `anthropic-thinking-prefix-mismatch` header, an unpublished Claude API diagnosis of why a replayed thinking block failed the preserved-thinking check, is not always visible. It can be missed on streamed responses, and a partner cloud's proxy is not guaranteed to forward it. Read its absence as "no diagnosis", never as "no break". Its detail (kind, pattern, changed path) is given only for thinking blocks that your own organization created, and for other blocks it carries just the bare fact.